An HTTP status alone does not say which failure occurred when a Claude Tag workspace update is rejected, since four endpoint-specific errors share status 403 and two share 404. For the Claude API's beta Update Slack Workspace endpoint, the distinguishing value is found in the response body at `error.details.error_code`. Error handling also needs to allow for the general HTTP errors, which any Claude API method can return.